**Starting and ending the workday with Claude**

Someone who wants a single page of priorities when they sit down, and a record of what happened when they finish, can get both from Claude Cowork. A morning run writes a briefing of under a page, and an evening run writes a wrap-up of the day. Claude Academy teaches this routine in a use case with a listed time of roughly 10 minutes, under the name "Daily bookends."